The Claude for Foundation Models package, hosted at github.com/anthropics/ClaudeForFoundationModels, is a Swift package that gives iOS and macOS apps their way of using App Attest with the Claude API. App Attest is the method that authenticates apps calling the API directly from the device. The package is in beta, which has two consequences: it needs the OS 27 betas, and its APIs might change while the beta lasts.